**Q: Suppose the estimating model in rfq-to-quote points to a cheaper way of making the part. Where does that idea end up?**

It stays inside your shop. The rfq-to-quote skill of the Claude for Manufacturing plugin ends in two documents: a sendable customer quote and an internal cost sheet marked `=== INTERNAL COST SHEET — NOT FOR CUSTOMER ===`. When the internal estimating model built in the design step suggests a cheaper way to make the part, the suggestion is recorded in `cost_down_proposals` on that internal sheet. The skill's rule is that it never goes to the customer.